**Q: One of my ATAC-seq libraries came out of nf-core/atacseq with 35% duplicates. A labmate says anything over 30% counts as poor quality. True?**

Not by the thresholds in the bio-research plugin's reference for nf-core/atacseq 2.1.2. There, 35% duplicates is acceptable, and the rating becomes poor only above 50%. The reference grades three read-level metrics:

| Metric | Good | Acceptable | Poor |
|---|---|---|---|
| Mapped reads | >80% | 60-80% | <60% |
| Mitochondrial reads | <20% | 20-40% | >40% |
| Duplicates | <30% | 30-50% | >50% |

The 30% figure your labmate remembers is the boundary between good and acceptable. Higher is better for mapped reads, while lower is better for mitochondrial reads and duplicates.